Setting up a common integration for @Claude, the agent that answers when tagged in a connected chat surface, involves several pieces: a credential, a network rule and, where applicable, MCP server entries. An admin can have them created without writing each one by hand by choosing a one-click integration template in the admin UI. That template is called a preset in the `config-guide` skill of the claude-tag-troubleshoot plugin, which lives in the GitHub repository anthropics/claude-tag-plugins.